A tripwire test, as the anthropic-sdk-rust `CLAUDE.md` defines it, asserts no behavior. It compares a hand-written list with the generated type the list was derived from, and it fails when the spec changes one without the other. Its failure message or comment names the hand-written code to update. A list that the compiler or type checker already checks against the generated type needs no such test. The file calls tripwires a stopgap: each goes away once the generator emits whatever depends on generated output.